**"/feedback is disabled by your organization's policy" in Claude Code**

This Claude Code message means that product feedback is turned off, so the command you typed does not open the feedback dialog. Two different situations produce it. In the first, your organization's policy doesn't allow product feedback from Claude Code. In the second, the feedback service refused a report that you sent earlier. The wording mentions an organization's policy in both cases, so seeing it does not by itself prove that an administrator set a policy.